**A teammate handed me a hook for our self-hosted Agent Proxy. I'll run a quick test first and review it later. Fine?**

Swap the order. Read a request hook before its first run, and a test run counts as a run. The review covers the whole installed `request` file, or the ConfigMap's `request` data in Kubernetes, plus any file that the hook runs.

Check what you read against the rules for a request hook, such as failing closed with `|| exit 1` on every read and command. Test it only after that. The care is warranted because a hook sees each session's `Authorization` and bodies and can read the proxy's own files, its key included.